A developer may wonder whether marking text as AI-generated makes it harder to read, lowers its quality or shifts what it says. For output from supported Claude models, none of those effects occurs. The mark on that output is Anthropic's text watermark, and it does not alter the readability, the quality or the meaning of what the model writes.